In Claude Managed Agents (beta), `/mnt/session/outputs` is the hand-off directory of Anthropic's cloud sandboxes: the session's system prompt directs the agent to copy its final deliverables into it. A `self_hosted` environment differs in three ways. The directory is absent, the system prompt omits the copy instruction, and the worker process that runs the session's tools uploads none of the results. Each output file therefore remains at the path where the agent saved it, which is typically somewhere under the worker's working directory.